**Okay, I got my first page of Message Batches back from the Claude API. What do I actually send to get the next one, and can I go backward too?**

Both directions work, using IDs from the response you already have. Each List Message Batches (`GET /v1/messages/batches`) response includes `last_id`, the last ID in its `data` list, and `first_id`, the first ID in that list.

For the next page, send `last_id` as the `after_id` query parameter. For the previous page, send `first_id` as `before_id`. Here `$LAST_ID` holds the `last_id` you received:

```bash
curl "https://api.anthropic.com/v1/messages/batches?after_id=$LAST_ID" \
    -H 'anthropic-version: 2026-10-21' \
    -H "Authorization: Bearer $ANTHROPIC_API_KEY"
```

The response's `has_more` boolean tells you whether further results remain in the direction you requested.